One choice closes for a Claude Platform workspace once you attach your own encryption key from AWS KMS, Google Cloud KMS or Azure Key Vault. That customer-managed key (CMEK) can't be detached or replaced with another key, and the workspace that carries it is barred from one switch. The option that it can no longer move to is **Legacy ZDR**.